**Two of our Claude orgs are stuck on HIPAA setup in different ways: one has a button that won't click, the other shows no card. Same ticket for both?**

They go to different teams, assuming that you're an organization admin. For the organization whose **HIPAA compliance** card in the Claude Console has a disabled **Enable** button, contact Anthropic support (https://support.claude.com) or your account team.

For the missing card, check the cause. If your company confirmed that the organization doesn't process protected health information (PHI), the Console hides the card, and PHI workloads need a separate organization. If it's missing for another reason, contact the Anthropic sales team (https://claude.com/contact-sales). Anthropic then executes the Business Associate Agreement (BAA) and enables HIPAA readiness for the organization.